**50 million input tokens a month. What's that on Claude Fable 5.2, per pricing tier?**

Input rates are the same for Claude Fable 5.2 and Claude Mythos 5.2, in USD:

| Tier | Per million input tokens | 50 million tokens |
| --- | --- | --- |
| Base | $8 | $400 |
| Batch processing | $4 | $200 |
| Fast mode | $16 | $800 |

For comparison, base input on Claude Fable 5.1 and Claude Mythos 5.1 is $10 per million tokens, so the same volume costs $500 there at the base rate. These totals cover input tokens only. Output tokens, cache writes, and cache reads have their own prices.